**Writing a rollout checklist for browser use across clouds**

*We validated Claude's browser use tool on one cloud account. Can I tick it off as supported for our other deployments too?*

Not yet. The browser use tool, declared as `browser_toolset_20260801`, is available only on select models, and the set of models changes from one platform to another. A passing test proves one platform-and-model pair, so confirm each pair you plan to ship. Claude Opus 5.6, for example, supports the tool on the Claude API but isn't listed for Amazon Bedrock, although it is listed for Amazon Bedrock (bedrock-runtime). Check the API surface as well: the tool is offered through the Messages API, and it isn't available in Claude Managed Agents.